**Four misconceptions about server-side context editing in the Claude API**

Context editing is a beta feature, enabled with the header `context-management-2025-06-27`, that clears chosen content from a conversation's history. Four mistaken beliefs about it are corrected here.

*"The SDK trims the messages before sending them."* Server-side context editing runs in the API, which applies the edits before the prompt reaches Claude.

*"Tool clearing and thinking clearing share one setting."* They are separate strategies, `clear_tool_uses_20250919` for tool results and `clear_thinking_20251015` for thinking blocks, and each can be configured independently of the other.

*"Clearing a tool result also removes the call that produced it."* By default, `clear_tool_uses_20250919` removes results alone. The tool calls, meaning the tool use parameters, are cleared as well only when `clear_tool_inputs` is `true`.

*"Every Claude model treats old thinking the same way."* When a request has no `clear_thinking_20251015` strategy, the outcome depends on the model:

- All prior thinking is kept on all Fable and Mythos models, Claude Opus 4.5 and later, Claude Sonnet 4.6 and later, and Claude Haiku 5.5 and later.
- Only the thinking of the turn in progress is kept on Claude Opus 4.1 and earlier, Claude Sonnet 4.5 and earlier, and Claude Haiku 4.5 and earlier.

Including `clear_thinking_20251015` overrides whichever default applies. Code that calls models from more than one class should include it and give `keep` an explicit value.